To control how deeply the model thinks, a developer uses `effort` and leaves the `thinking` field out of the request altogether. Anthropic gives this guidance for Claude Opus 5.5, a model whose adaptive thinking is always on and has no off setting.

```text
set:   effort
omit:  thinking
```

Code that is moving to Opus 5.5 and currently sends a `thinking` field should drop it and express the desired depth through `effort`.